"Everything tool" is the phrase Hércules Gimenes, Software Engineering Lead on Brex's Product AI team, used for Claude Code, Anthropic's agentic coding solution. Anthropic's October 30, 2025 article on Brex explains it as a tool useful for integrating Brex's domain knowledge with external best practices, with uses ranging from content designers building technical tools to data analysts democratizing access to data.